An operations lead at a chain of bakeries has an agent, built on the Claude TypeScript Agent SDK, that schedules its own stock checks. After each scheduling step he wants the dashboard to say when the check runs, whether it repeats, and whether it was written to disk or belongs only to the current session.

The `CronCreate` tool's output, `CronCreateOutput`, answers all three questions. These are the relevant fields, excerpted from the type:

```typescript
{
  id: string;
  humanSchedule: string;
  recurring: boolean;
  durable?: boolean;
}
```

`id` identifies the job, `humanSchedule` is a human-readable schedule that suits a dashboard, and `recurring` is a boolean for repeating jobs. `durable` is true when the job is persisted to `.claude/scheduled_tasks.json` and false when the job is session-only. Because `durable` is optional, the dashboard should also handle results that don't include it.